**All cases pass, yet the exit code is 1**

Scores are not the only thing that decides how Claude Code's `claude plugin eval` exits. One case file might not have loaded, or some runs might have ended on an API error, and either can produce exit code 1 while each scored case meets or beats the `--threshold` value. There is no need to guess which problem occurred, because the command states it in a single line. That line goes to stderr, and choosing `--json` output doesn't suppress it.